**Q: We custody with Schwab. Is it true that Claude can see cost basis and money-movement status, and not only account balances?**

That's correct. The Charles Schwab connector in Claude for Financial Advisors, Anthropic's suite of connectors and skills for advisors, connects Claude to Schwab Advisor Services custodial data. That data includes balances, positions, transactions, cost basis, alerts and money-movement status. Anthropic describes three uses for it: advisors can review client information, see which clients need attention and prepare for reviews. A connector, in this suite, is the component that gives Claude access to a provider such as a custodian.